`name` in the Claude API's code execution tool definition has exactly one valid value, `code_execution`. Its companion field, `type`, chooses the tool version. Both fields are fixed, and the tool requires no additional parameters, so the complete definition fits on one line:

```json
{"type": "code_execution_20250825", "name": "code_execution"}
```